**Q: What data does my status line program actually get from Claude Desktop?**

Claude Desktop on third-party (3P) sends the program one line of JSON on standard input, holding the session ID, the model, and the session cost:

```json
{"session_id":"local_1f0c2a9e-7b3d-4c58-9a16-5e2d8b40c7f3","model":{"id":"claude-sonnet-5","display_name":"Claude Sonnet 5"},"cost":{"total_cost_usd":1.24}}
```

Three rules apply when you parse it. A field with no value is left out entirely, so the program must handle a missing `model` or `cost`. Later versions can add fields, so ignore any that the program doesn't use. Finally, don't build a file path from these values, including the session ID.